**If someone on my team typos an MCP hostname in self-hosted Claude Managed Agents, do we only find out when the agent runs?**

You find out at save time, provided the mistyped host isn't on the allowlist. The self-hosted server rejects an agent whose Model Context Protocol (MCP) server host hasn't been allowed, returning a `400` error with this message:

```text
MCP server URL host "{host}" is not allowed
```

Compare the host in the agent's URL with the entries in `mcp.allowed_hostnames` in the settings file. An entry must be the exact hostname, and it doesn't cover subdomains. If the URL is wrong, correct it. If the host was never listed, add it, apply the change, and save the agent again.